**Checklist before the baseline run of a Claude eval hill-climb**

Run through these items while setting up `/claude-api hillclimb`, the loop that scores a Claude app on a fixed eval, reads failures, changes something and scores again. The example app turns a PDF into an HTML page.

1. **Record inputs on the result row.** The PDF that a case starts from goes into that case's line in `results.jsonl`. The full report viewer displays it above the first user turn.

   ```json
   "attachments": [{"kind":"pdf","ref":"baseline/inputs/case_3.pdf","alt":"source doc"}]
   ```

2. **Record outputs on the trace turn.** Save the generated page under the variant directory and reference it, relative to the flow root, from the turn that created it. The full viewer displays it below that turn.

   ```json
   {"role":"assistant","content":"...","attachments":[{"kind":"html","ref":"v2/out/case_3.html"}]}
   ```

3. **Set aside cases that the analyzer never opens.** The analyzer reads transcripts in order to propose changes, so by design it repairs the particular cases in front of it. A score on those cases reflects overfitting. The number that you report has to come from cases it did not read.

4. **Size the split to the case count.** Choose the lightest structure that still yields a held-out number you can trust. The default is a train/test split drawn at random and stratified by `tags[0]`, never by baseline score. With about 150 or more cases, a third validation slice is optional. A small set, or a cross-case metric such as ranking, is not split, and its per-round scores are labelled directional.